**We have two installs on one tunnel and only one knows the new subdomain. Enough?**

*I added a route for our new MCP server to one install of our Claude Enterprise MCP tunnel and pasted the bare hostname into the connector. Adding it fails.*

There are two problems. The subdomain in the connector URL must match a route in each install, and a request for an unknown name doesn't reach the proxy. Add the route where it is missing, or correct the URL if the subdomain is wrong. On Docker Compose, the subdomain must also be under `servers` in `config/tunnel-client.yaml`.

The bare hostname is the second issue. The connector URL needs your MCP server's path as well, for example `/mcp`.